**I keep seeing two different Illinois AI employment laws cited and can't tell whether they're the same thing under two names. Help?**

They are separate laws, and the AI Governance Currency Watch in Anthropic's claude-for-legal repository marks them as distinct. AIPA (820 ILCS 42) concerns video interview consent and has been in force since 2020; the file says to verify it with the Illinois General Assembly. HB 3773 is the Human Rights Act AI amendment, in force since January 1, 2026. Under it, employers may not use AI to discriminate in hiring, promotion, discipline or discharge, and notice is required. For HB 3773 the file points to the Illinois Department of Human Rights. Both statuses are given as of May 2026.